Time and token usage that keep climbing after a task looks finished can mean Claude Sonnet 5.5 is rechecking its own work. The model may be running further verification passes, using subagents for them if the harness offers any, or fixing nearby issues spotted earlier. This thoroughness is characteristic of the two highest effort levels, `xhigh` and `max`. Everyday jobs avoid most of it by running at `high` or lower, where it seldom happens.